Aisha wants to try her half-finished MCP server for a ceramics studio in a real Claude conversation. She plans to paste `http://localhost:3000/mcp` as the address of a custom connector, since that address works on her laptop.

It won't work there, because Claude reaches custom connectors from Anthropic's infrastructure, so `localhost` isn't reachable directly. She has to expose the server over a public HTTPS tunnel, with either of these commands:

```bash
cloudflared tunnel --url http://localhost:3000
```

```bash
ngrok http 3000
```

She then gives Claude the tunnel's `/mcp` URL. The tunnel should stay up only while she tests, because it exposes her local server publicly. The risk is concrete in her case. She started from the lazy authentication example server (sign-in deferred until a protected tool is called), whose `/authorize`, `/token` and `isTokenValid()` are stubs that treat anyone as signed in.